The Articulate plugin is a listing in the Claude marketplace that connects Claude to Articulate. Its tagline reads "Build interactive training right from Claude," which states its purpose: a person working in Claude can begin creating interactive training there, with the plugin serving as the link to Articulate. The listing, found at claude.com/marketplace/plugins/articulate, offers an "Add to Claude" button.